Late in the month, harmless file reads by a crossword-generating agent start getting refused. Nothing in the commands looks dangerous and no approval request shows up, so the developer begins rewriting prompts.

The Claude Managed Agents tool-use event points elsewhere:

```json
{
  "evaluated_permission": "deny",
  "evaluation": {
    "type": "auto",
    "evaluated_permission": { "type": "deny", "reason_code": "indeterminate" }
  }
}
```

Under the `auto` permission policy, a `deny` with the reason code `indeterminate` means that the server reached no determination and did not hold the call for approval. This happens, for example, when the organization is out of credits or at a spend limit, so those are worth checking first. A call that the server judged dangerous would carry `high_risk` instead.

Approving the call afterwards is not possible: a `user.tool_confirmation` for an event whose `evaluated_permission` is not `"ask"` is rejected with a 400.